Mei administers Claude Desktop for a newsroom that reaches models through an LLM gateway. She declared a 500,000-token window for the newsroom's devices, and sessions on the gateway's custom alias now use it. Sessions on other models behave as before, and she wonders whether something broke.

Nothing broke. `CLAUDE_CODE_MAX_CONTEXT_TOKENS`, set to a value like `500000` in the `env` block of Claude Code managed settings on each device, has a narrow reach. It changes the context window only where a Claude Desktop session would assume 200K tokens for a model ID that the session doesn't recognize. A model ID that the session recognizes is unaffected, and so is a session on the **1M context window** picker entry, which assumes 1M tokens. When Mei adds the variable to more devices, she follows "Add a key to Claude Code managed settings", because new managed settings can replace Claude Desktop's policy, including the sandbox.